Grace, a paralegal, has learned a routine for when Claude won't answer in a shared Slack channel: move to an internal channel or a DM and ask again. Today she gets something new, a notice only she can see that starts "Claude can't work with you in this conversation: it couldn't confirm".

This notice is the exception to her routine. In Claude Tag, which lets Slack users reach Claude by mentioning `@Claude`, the usual fixes for shared channels are to move the conversation to a single-workspace internal channel or a DM, or to have Claude turned on for a Slack Connect channel (one shared with another company). For this notice, Grace should instead ask her admin to check its causes.

The admin is whoever manages her organization's Claude account at claude.ai. If she doesn't know who that is, she can ask whoever set Claude up in the workspace.